**What Terraform can read about each tunnel**

Five pieces of information are available for each tunnel that the public beta Anthropic Terraform provider lists. The hostname is in `domain`, the unique identifier in `id`, and the human-readable name in `display_name`. Two timestamps, `created_at` and `archived_at`, record when the tunnel was created and when it was archived. Every one of the five is a read-only String, the timestamps included. They make up the nested schema for `items` on the `anthropic_beta_tunnels` data source.

```hcl
data "anthropic_beta_tunnels" "listed" {}

output "domain_by_id" {
  value = { for t in data.anthropic_beta_tunnels.listed.items : t.id => t.domain }
}
```